A serious violation of the Claude Code Action community's standards, which includes sustained inappropriate behavior, cuts a person off from interaction and public communication with the community for a specified period. While it lasts, the person may not interact publicly or privately with the people involved, and may not make unsolicited contact with those enforcing the rules. A permanent ban may follow if these terms are broken. The Code of Conduct of Anthropic's anthropics/claude-code-action repository names this third level Temporary Ban.